To hide the wait for long answers, the developer of a car repair advice tool added a fake progress bar. He would prefer to react to Claude's reply while it is still arriving.

The Anthropic Python SDK streams responses using Server-Sent Events (SSE). Adding `stream=True` to `messages.create` returns events to loop over:

```python
from anthropic import Anthropic

client = Anthropic()

stream = client.messages.create(
    max_tokens=1024,
    messages=[{"role": "user", "content": "Why do my brakes squeak?"}],
    model="claude-opus-5-6",
    stream=True,
)
for event in stream:
    print(event.type)
```

Each event has a `type`, printed here. Should the tool move to asynchronous code, the `AsyncAnthropic` client offers the same interface: write `stream = await client.messages.create(..., stream=True)` and iterate with `async for event in stream`.